Training and the current context are the two origins of everything that Claude, Anthropic's AI model, knows about the world. Some knowledge was baked into the model during training. The rest is part of the current context. Claude Academy explores where Claude's answers come from in "How context affects Claude's performance and cost," within the "How AI works" collection.